**Surely a spend limit on a running Claude Managed Agents session can only go up? I set mine too generously.**

It can move in either direction. Post a new `budget` to the session's own URL under the `managed-agents-2026-04-01` beta:

```bash
curl -X POST https://api.anthropic.com/v1/sessions/$SESSION_ID \
  -H "Content-Type: application/json" \
  -H "x-api-key: $ANTHROPIC_API_KEY" \
  -H "anthropic-version: 2026-10-21" \
  -H "anthropic-beta: managed-agents-2026-04-01" \
  -d '{ "budget": { "type": "limit", "max_list_cost": { "amount": "4000", "currency": "USD" } } }'
```

That body sets the cap to $40.00, because `amount` is in cents. The constraint is the list cost the session has already consumed: the new cap must exceed it. If $30.00 has been used, $40.00 qualifies, while $25.00 does not. This call changes an existing budget only; adding a budget is possible solely at session creation.